The browser use tool is the part of computer use on the Claude Platform that extends it to the web. Computer use lets an agent operate software from a screenshot; the browser use tool adds the structure of the page alongside that screenshot, so the agent acts on a specific field or button rather than a position on screen. Like the updated computer use tool, it supports multi-action turns, meaning several actions per turn. Anthropic says the page structure lets agents target web elements more reliably than with pixels alone.